Ivan runs a commercial cleaning company and follows up on unpaid invoices after 15 days. He wants Claude to remember that rule instead of hearing it again each time.

Skills in the Claude for Small Business plugin update when they are corrected. Ivan tells /invoice-chase that he chases at 15 days and asks Claude to add the change to the plugin. Claude then shows the updated version, and Ivan has to save the plugin again at that point. The next run uses the change.

The same three moves (correct the skill, ask Claude to add the change, save again) apply to other skills. He could, for example, tell /monday-brief, the skill that writes a one-page weekly summary, what to lead with.